Maven users who want Claude Platform on AWS from Java add a pair of artifacts, here at version 3.27.0 (Gradle builds declare the same pair):

```xml
<dependency>
    <groupId>com.anthropic</groupId>
    <artifactId>anthropic-java</artifactId>
    <version>3.27.0</version>
</dependency>
<dependency>
    <groupId>com.anthropic</groupId>
    <artifactId>anthropic-java-aws</artifactId>
    <version>3.27.0</version>
</dependency>
```

With both present, the platform is reached through the beta `AwsBackend`. To have the region come from the environment, the AWS config file or EC2 instance metadata, the code has to go through the default AWS Region provider chain, and the call that does so is `AwsBackend.fromEnv()`. Java doesn't read the environment for a region otherwise.